# How to use the VS Code additions from Claude Code 2.1.333

Claude Code 2.1.333 (November 30, 2026) added one setting, three buttons and several notices to Claude Code in VS Code. Running `claude --version` shows which version is installed.

**Try the new look**

1. Turn on the `claudeCode.newLook` setting, which this release added as a way to try a new look for the panel.
2. Reload. The setting applies only after a reload, so the panel stays as it was until then.

**Answer a held message**

A held message is one sent from another session that is waiting for your answer. The release gave these messages three buttons in VS Code: Deny, Deliver and Always deliver. If such a message expires with no answer, Claude Code shows a notice, which was also new in 2.1.333.

**Read the new notes**

- A note in the conversation appears when a fallback model answers.
- A note in two places, the diff tab and the permission prompt, appears when Claude writes over a file that the editor can't show.
- A notice appears when an MCP server asks for input that the panel cannot show. Before this release such a request was declined silently.